# Worked example: five Claude Code launches after a fullscreen crash

Priya's saved `tui` setting selects fullscreen rendering, the research preview renderer in the Claude Code CLI. She runs v2.1.236 or later and keeps the same version throughout. Since her sessions go fullscreen through that setting, their failures count. So would sessions that went fullscreen through an accepted startup dialog or through Claude Code's default.

1. **Launch one** opens fullscreen and crashes before it has started successfully. One failed start is recorded.
2. **Launch two** opens in the classic renderer and prints `Claude Code's fullscreen renderer didn't finish starting last time on this machine`.
3. **Launch three** retries fullscreen on its own. A successful start would have reset the count, but it crashes again.
4. **Launch four** is classic and prints `Claude Code's fullscreen renderer has repeatedly failed to start on this machine`.
5. **Launch five** is classic with no message. Claude Code stays this way until Priya updates it or runs `/tui fullscreen`. The count is kept per Claude Code version.

In the fifth session Priya wants to know why she isn't in fullscreen, so she types:

```
/tui
```

The `Current renderer` line names the failed start as the reason, as it does for as long as that is the cause.

She now has two choices. `/tui default` saves the classic renderer in her `tui` setting, and no relaunch happens. `/tui fullscreen` makes another attempt, and if that session also fails to finish starting, she should report the problem.